Strict input checking is a habit at a drone-survey firm. Its home-built permissions service, which controls access to self-hosted Claude Managed Agents in place of the built-in roles, rejects any incoming call whose interface version header differs from the single value it was written for. An upgrade to 0.20.0 is coming.

That check needs widening first. If your own authorization service (also called a policy engine) or its proxy checks the `X-Cma-Extension-Interface` header, it has to accept both versions, and the change belongs before the servers are upgraded. The same upgrade moves the servers' setting from `auth.server/authorizer@v1` in the old release to `auth.server/authorizer@v2` in 0.20.0.

The firm's developer should look in two places, the service's own code and any proxy in front of it, since either may perform the check. If neither one checks the header, this step doesn't apply.